Kwame, an admin at a design agency on the Enterprise plan, keeps reminding staff to read Claude's output from their own email and calendars before it lands in a Slack channel. Reminders aren't sticking.

Claude Tag has a switch for this on the Enterprise plan: **Require human review of every message that uses personal connectors**, on the **Personal connectors** tab under **Claude's access** at `claude.ai/admin-settings/claude-tag`. Personal connectors are the tools on a member's own claude.ai account. With the switch on, Claude holds every result for the requester's review, not only those the sensitive-content check flags. The approval prompt no longer offers **Allow**, and the **Home** tab of the Claude app in Slack no longer offers **Auto mode**.

With the switch off, each member's own choice decides which results Claude holds. The Team plan has no such switch and works that way too.